# How to place Claude Desktop's SSH settings keys

Claude Desktop's SSH sessions run Claude Code on a remote machine. These steps cover where to put the keys `sshConfigs`, `sshHostAllowlist` and `disableDesktopLocalSessions` for users who sign in to Desktop with a Claude account. All three belong in Claude Code's managed settings on each user's computer.

1. **Use Claude Code's mobile device management (MDM) policy if the computer has one.** On macOS the policy is the `com.anthropic.claudecode` managed preferences domain. On Windows it is the `HKLM\SOFTWARE\Policies\ClaudeCode` registry key.
2. **Use the managed settings file when there is no such policy.** On macOS, for example, the file is `/Library/Application Support/ClaudeCode/managed-settings.json`.
3. **Choose the policy when a computer has both.** Once any policy key is set in the MDM policy, Desktop by default ignores the SSH settings keys in the file, so they have to go in the policy.
4. **Repeat the keys in server-managed settings if you deliver them.** Set the keys there and on each computer. A `sshHostAllowlist` value that exists only in server-managed settings leaves a gap, because Desktop can allow any host while it doesn't have your organization's settings.
5. **Leave Desktop's own device management policy alone.** It is separate from Claude Code's MDM policy, and with a Claude account Desktop ignores these three keys there.